**Q: Let me check I've got the two Zoom web modes straight. One drops the meeting into an element on my page so I can design around it, and the other takes over the whole page?**

That matches how the Zoom plugin's Embed Meetings guide, in Anthropic's knowledge-work-plugins repository, describes the Zoom Meeting SDK for web. The first mode is Component View. It provides extractable, customizable UI elements and embeds the meeting in a specific DOM element, which lets you build your own UI around it.

The second mode is Client View. It opens a full-page meeting experience with the traditional Zoom UI. The two also come from different imports in the guide's code: Component View uses `ZoomMtgEmbedded` from `@zoom/meetingsdk/embedded`, and Client View uses `ZoomMtg` from `@zoom/meetingsdk`.